Pruning old turns from conversation history, rewriting `system`, changing `tools` or moving to a different model are all ways a Claude API project might try to cut spend. Each of these edits can be affected by the preserved thinking check. Before proposing a diff for one of them, two questions need answers: does the model in use run the check, and what does a failed check do on that model? Both answers are on Anthropic's Preserved thinking page, which should be fetched before the change is written up.